A game studio stores its code in Perforce, and Dmitri, a tools programmer there, wants Claude Code sessions to work in isolated copies. So far he has prepared each copy manually before starting a session.

Out of the box, Claude Code builds the isolated working copy with `git worktree`. Configuring a WorktreeCreate hook replaces that git behavior, which makes room for another version control system such as SVN, Perforce or Mercurial. Dmitri's script makes the checkout and returns the directory path, and Claude Code uses it as the session's working directory.

There is one side effect to plan for. Since the hook takes over from the default, the CLI doesn't process `.worktreeinclude`. Any local configuration the new copy needs, such as a `.env` file, has to be copied in by the hook script itself.